Sandboxes first, server afterward: that sequence protects data during an upgrade of self-hosted Claude Managed Agents. A sandbox can hold memory store files that aren't saved yet, and those files are lost if the server is no longer running when the sandbox stops. The point at which you begin to stop this running work marks the start of the upgrade's maintenance window.